**Side by side: the environment service key and the per-session `secret`**

A worker for Claude Managed Agents self-hosted sandboxes (beta) is the process you run to pick up work and return results. It handles two credentials with different reach and different handling rules.

| | Environment service key | Per-session credential |
|---|---|---|
| Name | `ANTHROPIC_ENVIRONMENT_KEY` | `secret` (`Secret` in the C# and Go SDKs) |
| Reach | One environment's work queue | One session |
| Use | Polling the queue and submitting results to sessions | Stands in for the service key when a claimed work item carries it |
| Memory store endpoints | Rejected | Required |
| Where it goes | A secrets manager | Only the sandbox serving that session |
| Where it must not go | Environment files, sandbox images | Images, shared volumes, logs |

The memory row explains a common failure. Memory stores are hosted by Anthropic, and a worker that calls their endpoints with the service key is turned away. It has to use the `secret` from the work item.

The reach row shapes deployment. A key for an environment that many users share extends to every session in it. When the sandbox executes untrusted code, consider a separate workspace and environment for each trust boundary, such as each user, so that one key covers only that boundary's sessions.

Storage and rotation of the service key are your job. Rotate it at once if you suspect exposure, since Anthropic can spot anomalous usage but cannot know that a key was compromised.

These key rules change on cloud platforms, where the worker authenticates with the platform's credentials instead of the environment service key.